The Tableau plugin for Claude, which Tableau makes and lists in the Claude marketplace, has three tools for extract refresh tasks:

- `list-extract-refresh-tasks`
- `delete-extract-refresh-task`
- `update-cloud-extract-refresh-task`

The verbs in the names are list, delete and update. The update tool is the only one of the three with `cloud` in its name, and the list tool is the only one that ends in the plural `tasks`.